The build-mcpb skill in the mcp-server-dev plugin ships two reference files for developers of MCPB bundles, which are local MCP servers packaged with their runtime. `references/manifest-schema.md` is the full field reference for `manifest.json`. `references/local-security.md` covers path traversal, sandboxing and least privilege, and the skill describes it as mandatory reading, not optional.